Mounting a `github_repository` resource on a Claude Managed Agents (beta) session triggers a scan of the repository's root `.claude/skills` directory as the session starts. Every skill the scan finds becomes available to the agent. Skills are reusable, filesystem-based resources that give an agent domain expertise, and these ones need neither an upload nor an entry in the agent's `skills` array (`Skills` in C# and Go). Since nothing reviews them before they load, the repository has to be one you trust.